A paralegal at a mid-sized firm works in one conversation for days. Short questions get answers, but the app stalls when it tries to summarize the history to make room. The firm's network administrator recalls that the proxy collects each response in full before sending it on.

That collecting is buffering, and an LLM gateway for Claude Desktop on 3P (third-party) must stream responses without it, including the provider's SSE (server-sent events) `ping` events. The requirement affects compaction of long conversations and Auto mode verdicts. Compaction is exposed because the summary request that compacts a conversation carries the whole conversation. While the provider works on it, pings can be the only bytes on the connection, so a proxy that holds them back leaves the session seeing nothing. The administrator should turn off buffering so that pings and all other events pass through as they arrive.